**Q: My webhook alert reached Claude and it went off fixing things, which is great, but my CI system never heard back. I assumed Claude's answer would go back the way the alert came in?**

It doesn't with a one-way channel. In Claude Code, a channel (currently in research preview) is an MCP server that pushes events into your session, and a one-way channel only forwards them inward. Claude acts on the event inside the session, reading files, running commands or doing whatever the message calls for, but it sends nothing back through the webhook.

To get replies out, make the channel two-way by exposing a reply tool, an MCP tool that Claude can call to send a message back. A two-way channel also sets `capabilities.tools` to `{}` in its `Server` constructor.